A total of 5,816 tokens, split into 5,611 input and 205 output, was the usage reported for the last Claude API response in an expense-analysis run on `claude-sonnet-4-6`. The figure covers that one response, not the whole run. Behind it sat a mock API whose `get_expenses` function can return several hundred metadata-heavy line items for a single employee in a quarter. The agent, from the Claude Cookbook tutorial of November 24, 2025, used Programmatic Tool Calling (PTC), where Claude's code fetches and processes tool results in the code execution environment.